**Where you are on top, what you've used below: a two-row Claude Code status line**

One way to organize Claude Code's status line, the bar at the bottom that shows a script's output, is to put location on top and consumption underneath. The top carries a cyan model name, the folder and the git branch. The bottom carries a colored context usage bar with its percentage, a yellow estimated cost and the elapsed time. Claude Code's multi-line example follows this arrangement, and its Python version ends with:

```python
print(f"{CYAN}[{model}]{RESET} 📁 {directory}{branch}")
print(f"{bar_color}{bar}{RESET} {pct}% | {YELLOW}${cost:.2f}{RESET} | ⏱️ {mins}m {secs}s")
```